An availability figure above 100% can appear in a morning production report when a machine ran unscheduled overtime. Availability is one of the three OEE components, alongside performance and quality. Claude is told to show the over-100% value rather than cap it, a rule set by the `daily-production-report` skill of the Claude for Manufacturing plugin from Anthropic.